**The Refinement Pass in Anthropic's canvas-design Skill**

A skill, in Anthropic's GitHub repository anthropics/skills, is a folder of instructions, scripts and resources that Claude loads dynamically to improve its performance on a specialized task. The canvas-design skill, defined in skills/canvas-design/SKILL.md, covers posters, art and other static pieces. It has Claude write a design philosophy (an aesthetic movement described in a .md file) and then express that philosophy on a canvas, delivered as a .pdf or .png file.

The first canvas is not the end of the job. Under the heading "FINAL STEP", the skill directs Claude to take a second pass, returning to the code and refining and polishing further so that the piece becomes "a philosophically designed masterpiece."

To set up this pass, the skill presents a critique as though it had already been delivered. It tells Claude that the user has already said, "It isn't perfect enough." According to that stated feedback, the work must be pristine and a masterpiece of craftsmanship, "as if it were about to be displayed in a museum."

The skill is specific about what refinement means. Claude is to avoid adding more graphics. It should instead refine what has been created and make it "extremely crisp", while respecting the design philosophy and the principles of minimalism entirely. Two moves are named as the wrong direction: adding a fun filter and refactoring a font. In their place, the skill asks Claude to consider how the existing composition can be made more cohesive with the art.